**Questions and answers: quoting unfamiliar work in Claude for Manufacturing**

These answers describe how the quote-build skill of the Claude for Manufacturing plugin tells Claude to handle a part or a quantity the plant has little experience with.

*Where does Claude look for a past job to check a price against?*
It searches first for the same part number, then for similar parts by material, process and size. Such a job is called a comparable, and the skill considers it the quickest sanity check available to an estimator.

*What happens when the part is genuinely new and the search finds nothing?*
Claude says so clearly and does not produce a confident number off nothing. It turns to the hours ladder, the skill's ranked bases for estimating the hours of each operation. Where a confirmed geometry estimate exists, hours come from it, which is rung 3. First principles, rung 4, is used only when there is nothing better.

*How are those hours presented?*
On either rung, every operation is labelled with the rung it came from and names what would firm it up. The split between setup hours and run hours is preserved.

*Do all costs move together as quantity changes?*
They do not. Material is roughly linear in quantity, and labor scales with it but often improves with a learning curve. Setup, the one-time cost of preparing a machine for the job, stays the same and is simply divided among more units.

*What if the customer wants far more than the plant has ever run?*
Claude flags the extrapolation explicitly. The skill's example is a price at 50,000 units derived from experience at 500, which it classes as an extrapolation and not a quote.